**Q: How do skills reach the model in anthropics/commerce-agents, and does that change across runtimes?**

The static prompt holds only an index of the skills, produced by `SkillRegistry.index_block` and sorted by name. A skill's full text arrives on demand: the `load_skill` tool returns one skill body, implemented by `_load_skill` in `commerce_common/execution.py`.

The other runtimes reuse the same skill directories. On the Agent SDK, `ensure_project_skills` links them into `.claude/skills/`, and `SKILL_TOOL_ADAPTER` points the model at the SDK's own `Skill` tool; both are in `commerce_common/agent_sdk.py`. For the hosted manifests, the directories are listed under `skills[]` in `agent.yaml`.